A developer at a car rental company has a Claude support chatbot that posts each reply as one finished block. She wants the text to appear gradually, as though an agent were typing it, and needs to know which parts of her system must change.

The feature is streaming, which delivers a response progressively as it is generated. Adding it to a Claude support chatbot involves four steps:

1. Call the Anthropic Streaming API so that responses are streamed.
2. Prepare the front end to process chunks of text as they come in.
3. Render every chunk when it arrives, which simulates real-time typing.
4. Build a mechanism that saves the complete response.

The middle two steps produce the typing effect in her chat window. The last lets a renter who leaves the chat and comes back still view the reply.